**Turn threads into docs and tickets (Claude Tag use case)**

"Turn threads into docs and tickets" is a use case of Claude Tag, which is Claude in Slack, mentioned as `@Claude`. Starting from a discussion, Claude produces one of five outputs: a decision doc, a status memo, a ticket, a send-ready reply or a hosted web page. Anyone can use it. No connection (a tool linked for the channel by an admin) is required, and Drive or an issue tracker is optional.